Teachers upload short nature descriptions to a worksheet builder, which must fill in named blanks and show the sentence behind each one. The developer's early prompts brought back chatty paragraphs that were awkward to split.

Citations in the Claude API suit this, paired with a prompt that fixes the line format. The request carries a `document` block with citations enabled, here containing "The grass is green. The sky is blue.", and this text as the question:

```text
Extract these fields from the document: grass_color, sky_color.
Answer with one line per field in the form "field: value", and cite the document for each line. After the colon, write only the value, with no explanation or quotation.
```

The prompt names the fields, sets the "field: value" form, requests a citation on every line, and rules out explanations and quotations after the colon. For another worksheet, swap in different field names.